**COBOL and the Modernization Problem**

COBOL remains in heavy production use. According to Anthropic's article "COBOL Modernization with AI: Breaking the Cost Barrier," the language handles an estimated 95% of ATM transactions in the US, and hundreds of billions of lines of it run every day in critical systems for finance, airlines and government.

The supply of people who can read that code is moving the other way. Anthropic says the number who understand COBOL shrinks every year, and it gives three reasons. The developers who built the systems retired years ago, and their institutional knowledge left with them. The production code has been changed repeatedly over decades while its documentation fell behind. Only a handful of universities teach the language, so few replacements arrive.

*COBOL modernization* is the process of updating these legacy applications while preserving the decades of business logic embedded in them. An organization can rehost an application on new infrastructure, refactor its code, rewrite it in a modern language like Java, or replace the system entirely. Cost has historically been the barrier, and the most expensive step is understanding what the code does.

Anthropic separates this work from typical legacy refactoring, in which engineers update familiar code to use better patterns. A COBOL team has to reverse engineer business logic, untangle dependencies that evolved over decades, and translate institutional knowledge that now exists only in the code itself. Doing so once required what the article calls "armies of consultants" who spent years mapping workflows. The timelines were long, the costs were high, and few organizations were willing to take them on.